**I'm estimating costs for a big extraction job. Is enforcing a JSON schema on Claude free, apart from the output itself?**

Budget a little extra on the input side. When a request uses Claude structured outputs, Claude automatically receives an additional system prompt explaining the output format. You don't write or send this prompt, but it raises the input token count slightly, and those tokens cost the same as tokens in any other system prompt. The rates are on the Claude pricing page.

For a large job, two compatible features help. Token counting counts tokens for structured outputs requests without compiling the schema, and batch processing handles structured outputs at scale with a 50 percent discount.